**Q: Copied our agent definition from the Claude API over to Amazon Bedrock, and I'm unsure about the multi-agent part. How is it declared in Claude Managed Agents, and does it carry over unchanged?**

Multiagent abilities come from a `multiagent` block in the agent's definition, and that block carries a `type`. This is the minimal form with the `multiagent_20261001` type:

```json
{
  "multiagent": { "type": "multiagent_20261001" }
}
```

That snippet does not carry over to Amazon Bedrock. There, the block takes only the `coordinator` type, and `multiagent_20261001` is not available. Advisor models, which a session's primary thread can otherwise consult for guidance, are also unavailable on Bedrock. Multiagent orchestration is in beta on every platform that offers it, under the beta header `managed-agents-2026-04-01`.